**Signing in again when Claude Code has no cloud credentials**

A fresh sign-in followed by a retry is the standard remedy when Claude Code can't obtain credentials on its machine. AWS users can run a command such as `aws sso login --profile myprofile`, and Google Cloud users can run `gcloud auth application-default login`. One case is handled differently: an AWS chain that hung instead of failing, marked by the detail `AWS default-chain credential resolve timed out`, has its own timeout troubleshooting. The sign-in fix covers the other causes of `Could not load AWS credentials` and `Could not load Google Cloud credentials`.